Does an agent need subagents before it can ask another model for advice? In Claude Managed Agents (beta) it does not: mid-turn consultation works for an agent with a roster and for one without. The consulted model is also not declared alongside the roster, so neither `subagents.predefined_agents` nor `workflows.predefined_agents` ever lists it. It has its own place in the `multiagent` block, the `advisor` member, which takes exactly two fields, `type` and `model`.